A cloud architect reading about KPMG's AI plans has a practical question: where will the firm's information sit once it uses Anthropic's new protections for business customers? Todd Lohr, KPMG US Vice Chair, addressed this in an interview dated November 23, 2026, speaking about Enterprise Frontier Safeguards, Anthropic's misuse-detection offering then in public beta. One key tenet of the safeguards architecture, he said, "will be the ability for us to retain data in cloud infrastructure we control." Lohr spoke in the future tense about the effect too. Where KPMG has regulated or highly sensitive data, he expected built-in safeguards to let the firm confidently accelerate AI deployment across highly regulated and sensitive client engagements, moving faster in how and where it uses AI.